**Q: Any AUS support in the nCino plugin for Claude?**

Yes. nCino Mortgage LO MCP, the plugin in the Claude marketplace that lets loan officers manage their nCino Mortgage pipeline directly from Claude, includes two AUS tools:

- `ncino_mortgage_run_aus`
- `ncino_mortgage_fetch_aus_history`

Going by their names, the first runs AUS and the second fetches AUS history. They are two of the plugin's 22 tools, and the other 20 cover loans, loan applications, borrowers and partners. According to the plugin's listing, every action taken through nCino Mortgage LO MCP runs against the user's existing permissions and is written to the audit trail.